A firewall administrator prefers outbound allowlists and has been handed the gateway VM that carries traffic for Claude Code runners. She needs to know what it must still reach.

The Claude Code self-hosted Agent Proxy, which is in public beta, is allowed every outbound destination that isn't blocked, and internal ranges that sessions don't need should be blocked. If she uses an allowlist, it has to keep these paths:

- every host and port that sessions call, including the Anthropic hosts allowed by default
- DNS
- the machine's OS update mirrors
- `claude.ai` and `downloads.claude.ai`, which install and update the proxy's Claude Code
- any cloud services the proxy uses
- the Anthropic API on port 443

For `claude.ai` and `downloads.claude.ai`, she uses a firewall that matches host names.